**Keyboard input for a Claude desktop agent (TypeScript)**

Entering text and pressing keys are two separate tools when Claude uses a desktop through the beta computer toolset of the TypeScript SDK. For key presses, read the key from `input.text`, default a missing count with `input.repeat ?? 1`, and put that code in the `key` method, whose input is `BetaComputerKeyInput`. For text entry, send `input.text` from a `BetaComputerTypeInput`; the method name carries a trailing underscore, `type_`, although the tool itself is called `type`. Both override methods of `BetaAbstractComputerToolset20260801`.

```typescript
protected override async type_(
  ctx: BetaToolsetCallContext,
  input: BetaComputerTypeInput
): Promise<void> {
  await this.display.type(input.text); // display: your own desktop wrapper
}
```